**Is there a Claude plugin that makes a logo I can actually save as an image file?**

Yes. SVG Logo & Icon Maker is a plugin listed in the Claude marketplace on claude.com, and its purpose is to produce a finished graphic as a file. It covers logos, icons, badges and labels. The output comes in one of three file formats: PNG, PDF or EPS. Despite the "SVG" in the plugin's name, those three formats are what it exports to; SVG is the format that Claude draws in or starts from before the export. The marketplace listing has an "Add to Claude" link for adding the plugin.